**How to sequence a Zoom Contact Center integration on iOS**

These steps follow the Contact Center 5-Minute Preflight Runbook, part of the partner-built Zoom plugin in Anthropic's knowledge-work-plugins repository. The runbook gives this as the common order for native and mobile apps:

1. Initialize the SDK context early.
2. Get the service instance.
3. Initialize that service with `ZoomCCItem`.
4. Register the listener or delegate.
5. Call `login()` where it is required, which is typically for chat and ZVA.
6. Call `fetchUI()` to present the channel view.

Two further tasks are specific to iOS. First, forward the app lifecycle callbacks, including `appDidBecomeActive` and `appWillTerminate`, to `ZoomCCInterface`. Second, look through the code for a deprecated callback. The runbook lists `onService:error:detail:` as deprecated in the iOS SDK, and its replacement adds a `description:` part:

```
onService:error:detail:                (deprecated)
onService:error:detail:description:    (replacement)
```

If the integration misbehaves after these steps, two entries in the runbook's decision tree apply. Events that do not fire on a switch or an end suggest that listeners were not attached early enough or were removed incorrectly. In that case, confirm that step 4 runs before `login()` and `fetchUI()`, as the order shows, and review the code that removes listeners. A rejoin that fails on mobile has a different likely cause, which is a mismatch in the deep-link or scheme configuration.